**Q: I hand-wrote a list of union variant names in the Anthropic Java SDK, and the generated code has the same names. Missing one would break things. My understanding is that I need a test guarding it. Correct?**

Correct. The REVIEW.md of anthropics/anthropic-sdk-java tells reviewers to report as Important "a hand-written list of fields, variants or names that generated code also carries, where a missed member would cause a bug, with no tripwire test." The rule has three conditions: the hand-written list duplicates something in generated code, leaving out a member would cause a bug, and no tripwire test exists. Your list of variant names meets the first two, so without a tripwire test it would be reported as Important.